**The key is called `environment_id`, so surely I have to hunt down an ID string before I can fill in Field monitor's deployment file?**

The name suggests that, but the Field monitor quickstart for Claude Managed Agents puts a relative file path there. It does the same for the agent. The top of the deployment YAML, the file that says when and how the agent runs, reads:

```yaml
name: Weekly field digest
agent: "./agent.md"
environment_id: "./environment.yaml"
```

Neither value is an ID. `agent` names the Markdown file that defines Field monitor, and `environment_id` names a YAML file for the environment. Both are quoted strings beginning with `./`. If you rename or move either file in your own copy, update the matching path in the deployment so that it still points to the right place.